`SearchMcpRegistry` and `SuggestConnectors` are two Claude Code tools that deal with claude.ai connectors. `SearchMcpRegistry` takes a keyword and looks for matching connectors. `SuggestConnectors` builds on that search, suggesting connectors drawn from the `SearchMcpRegistry` results. Both tools are restricted to cloud sessions. The related `ListConnectors` tool, which lists the claude.ai connectors already installed, has the same restriction.